**I pasted some text into a Claude Tag Bundle's instructions. It's short and looks normal, but Update Bundle gives `400`. What could be wrong?**

Check for characters you can't see. Update Bundle in the Claude Tag API (beta, Claude Enterprise organizations only) returns `400` when `instructions` holds hidden characters, such as control characters, directional formatting characters, or runs of invisible characters. It also returns `400` for text that isn't empty but has no visible character, like white space alone.

Ordinary layout is allowed: tabs, line feeds, and carriage returns don't count as hidden. There is one exception to both checks. When the text you send is identical to the instructions already stored, the API skips the visible-character and hidden-character checks, so they apply only once the text differs.